"Baseline" means the current setup of the workload in a measured Claude API latency search, the staged comparison of latency changes on an eval. It appears in every pass. A pass runs a set of configurations (model x effort x thinking combinations) over the same tasks in interleaved fashion, and the baseline is always one of them, interleaved with the rest.